# Environment, files, session and time in Claude Code's `diff` mod

The `diff` mod is the plugin built into Claude Code that answers `/diff` with a pane of the session's uncommitted changes. Like every mod, it hooks the engine's events as functions `($, e, next)`, and many of its calls on `$` concern the surroundings in which it runs.

Three environment variables are read through `env.get`. They are `CLAUDE_CODE_DISABLE_FILE_CHECKPOINTING`, `CLAUDE_CODE_SESSION_KIND` and `HOME`.

On the file system, the mod makes three calls, namely `fs.list`, `fs.read` and `fs.stat`. Settings come through `settings.read`, and the store is reached through the pair `store.get` and `store.set`.

Four calls concern the session: `session.cwd`, `session.id`, `session.messages` and `session.root`. Time is handled by another three, `clock.after`, `clock.every` and `clock.now`.

Two further calls touch tools and rules. The mod calls `tool.check` for exactly three tools, `Read`, `Grep` and `Glob`, and it calls `state.get` for the added folders, which are held in the engine's `rules`. In the pane itself, as in the built-in panel, files under a `Read` deny rule are left out and counted as read-denied. Files whose rules can't be checked are also left out, and these are counted as not shown.